**Am I right that posting a login code to Slack counts as worse than showing it in the chat?**

Yes, that is how the Gmail inbox traps guide in Anthropic's Small Business plugin ranks them. Its rule against reproducing authentication codes gets harder the farther the output travels. A code that appears in the chat is already bad. A code in a Slack post or a saved document is worse for two reasons: it lasts beyond the conversation, and it reaches people who were never part of that conversation. For that reason the guide gives outward writes the strictest reading of the rule that authentication material, including one-time passwords and reset links, stays in the inbox.